`"advisor"` is the only valid `name`, and `"advisor_20260301"` the only valid `type`, for the advisor tool definition in the Claude Messages API. Both are required strings. The tool, in beta under the header `advisor-tool-2026-03-01`, lets a faster executor model consult a higher-intelligence advisor model during generation. The third required field, `model`, is the one you choose:

```json
{
  "type": "advisor_20260301",
  "name": "advisor",
  "model": "claude-opus-5-6"
}
```